A technical writer asks Claude Code to draft a release announcement and place it on her clipboard so she can paste it into an email. She works with the sandbox turned on, Claude runs `pbcopy`, the command fails, and she ends up selecting the text with her mouse.

The `/copy` command in Claude Code is the route to take when a clipboard command fails inside the sandbox. Claude Code 2.1.267, released September 9, 2026, improved its sandbox guidance so that Claude suggests `/copy` when clipboard commands such as `pbcopy` fail there. The change concerned the advice Claude gives after such a failure. In her case, she types the command at the Claude Code prompt:

```
/copy
```